A model, a system prompt, and a set of tools together make up an agent in Claude Managed Agents. To keep that bundle in Terraform, for instance `claude-opus-5-6` with a short prompt and the built-in `agent_toolset_20260401` toolset, write all three in one block. The beta Anthropic Terraform provider calls this resource type `anthropic_beta_agent`.

```hcl
resource "anthropic_beta_agent" "assistant" {
  name   = "quickstart-assistant"
  model  = { id = "claude-opus-5-6" }
  system = "You are a concise, careful assistant."
  tools = [{
    agent_toolset_20260401 = {
      configs = [
        { web_search = { enabled = false } },
        { web_fetch = { enabled = false } },
      ]
    }
  }]
}
```